**Q: An old Claude Code config of mine has a SessionEnd matcher on `bypass_permissions_disabled`, and it never fires now. Did I break something?**

Your config isn't at fault; the value itself is gone. `SessionEnd` hooks run when a session ends, and their matchers filter on the exit `reason`. The `bypass_permissions_disabled` reason was removed in Claude Code v2.1.234, and Claude Code doesn't send it, so a matcher waiting for it has nothing to match. Delete it from your `SessionEnd` matchers. The reasons you can still match are `clear` (the `/clear` command), `resume` (interactive `/resume`), `logout`, `prompt_input_exit` (exiting while the prompt input is visible) and `other`.